Reddit Ads by Markifact is a plugin listed in the Claude marketplace. It lets a user create, manage and report on Reddit Ads from inside Claude. The plugin comes with an approval condition that covers all of its changes: every change it makes waits for the user's approval before it goes ahead.